Secrets for a Model Context Protocol (MCP) server can stay out of an agent definition on Claude Platform: the server is declared on the agent, and every session provides credentials by pointing to a vault. That arrangement is how Managed Agents handles MCP. Sending the server details again on each call, as `mcp_servers` plus a matching `mcp_toolset` entry in `tools`, is the pattern of the other product, the Messages API, through its beta MCP connector.